The Tools section of the MCP Inspector is where most debugging time is spent when developing an MCP (Model Context Protocol) server with the Python MCP SDK. Selecting a tool there displays its details and supplies input fields for testing it. For a tool named `read_doc_contents`, for example, the Inspector offers a `doc_id` field in which to type a document ID.